`celebrate` is one of the seven states of the claude-desktop-buddy desk pet, the example ESP32 device that Anthropic built to connect to Claude for macOS and Windows over BLE (Bluetooth Low Energy). Its trigger is a level up, and a level up happens every 50K tokens. While the pet is in `celebrate`, the animation shows confetti and bouncing.